A technical writer documenting the desk_agent eval in Anthropic's claude-cookbooks repository has a claim with custom add-on equipment, extra work billed after the repair was done, and a job sent out to another business. She wants to describe how each is paid.

Step 9.4 of the fictional Acme Insurance manual covers all three. Aftermarket (custom) equipment lines are paid up to $1,000 in total across all such lines, unless a custom equipment schedule is in effect, in which case they are paid in full (EXCL-10). Supplement lines sent after the work was already finished, with no supervisor approval on file, are re-priced under items 1 to 5 of step 9.4 and then paid up to $500 in total. Supplements requested before the work and approved count as ordinary lines. Sublet lines with an invoice on file are paid as billed.